**My company reaches Claude through Claude Platform on AWS, and I sign in with AWS SSO. Do I also need an Anthropic login for `ant`?**

You don't; `ant auth login` doesn't apply to Claude Platform on AWS. With `ant` 1.42.0 or later (`ant apply` needs a newer version), set a region and workspace, or pass `--aws-region` and `--aws-workspace-id`:

```sh
export AWS_REGION="<region>"
export ANTHROPIC_AWS_WORKSPACE_ID="<workspace id>"
ant auth status
```

Every command, `ant apply` included, then goes to the AWS gateway. Requests are signed with SigV4, the AWS request-signing scheme, using whatever the AWS default credential chain finds: `AWS_PROFILE`, SSO, environment keys or a role. Other credentials such as `ANTHROPIC_API_KEY` outrank these settings, so check that the status output shows AWS as active.